**Indirect prompt injection isn't limited to async tools**

Indirect prompt injection means instructions hidden in content that a tool returns to Claude, placed there to try to redirect it. Every tool used with the Claude Messages API is a possible channel, whether it returns at once or is answered later through async tools. The exposure comes from text that the developer doesn't control: tickets, emails, build logs and fetched pages. Anyone able to influence that text might write instructions into it.